`within_boundary` is the only result from OpenShell's prover (`openshell-prover`) that passes a proof in openshell-policy, the anthropics/claude-quickstarts reference that holds Claude Managed Agents sandboxes inside a signed ceiling on network access. The five other results all count as failures: `exceeds_boundary`, `unsupported`, `inconclusive`, `invalid_input` and `error`. In addition, the exit code must agree with the result.